**Retiring a pile of shell exports**

Olga, a mobile developer, keeps a shell snippet of `export` lines that she pastes into each new terminal so Claude Code talks to Google Cloud. She also guesses at which Claude models her project is allowed to call.

The login wizard for Google Cloud's Agent Platform, formerly Vertex AI, deals with both problems. She runs `claude` (or `/login` if already signed in) and picks **3rd-party platform**, then **Google Vertex AI**. After she chooses an authentication method, the wizard asks for her project and region, checks which Claude models that project can invoke, and lets her pin them. It stores the outcome in the `env` block of her user settings file, so she no longer has to export the environment variables herself.